Writing code, reading files and searching the web are among the abilities that an agent in the Claude Managed Agents beta can gain from one entry in its `tools` field. That entry turns on the pre-built agent toolset, whose type is `agent_toolset_20260401`, as this Python SDK call shows:

```python
agent = client.beta.agents.create(
    name="Coding Assistant",
    model="claude-opus-5-6",
    tools=[{"type": "agent_toolset_20260401"}],
)
```